**Claude Code 2.0.45: Microsoft Foundry and the `&` prefix**

Claude Code 2.0.45 added support for Microsoft Foundry, with documentation at https://code.claude.com/docs/en/azure-ai-foundry. The release also gave a special meaning to the `&` character at the start of a message: a message that begins with it is sent as a background task to Claude Code on the web.